A woman who runs a small online pottery shop posts long product addresses in her newsletter and on social media. She wants shorter addresses, some idea of how often people click them, and a way to handle the routine upkeep from Claude, the assistant she already uses.

Linkly fits that need. It is a link-management and analytics platform, and the Claude marketplace lists it as a connector, meaning an integration that gives Claude tools for working with another service. The listing sums up its purpose in one line: "Create and manage short links, track click analytics, and automate URL management." Those three jobs match her three wishes. To get started, she opens the Linkly page in the Claude marketplace and selects "Add to Claude", which opens in a new tab.